**`CLAUDE_CODE_PROJECT_DIR_NAME` in Claude Code**

`CLAUDE_CODE_PROJECT_DIR_NAME` is an optional environment variable that Claude Code 2.1.234 added on August 17, 2026. It is meant for hosts that give each session its own config directory. Such a host can use the variable to choose a short name for the per-project transcript directory.